While a batch sent to the Claude API's beta `POST /v1/messages/batches` endpoint is still running, its requests are counted as `processing`. They shift to `succeeded`, `errored`, `canceled` or `expired` only after the whole batch finishes, so the tally does not show request-by-request progress. At any moment the numbers sum to the batch's total request count. This per-status tally is the `request_counts` field of the Message Batch object.